A journalism student browsing the Claude marketplace opens the page for the Apify plugin and keeps meeting the word "Actor". She wonders whether it names a person, an AI persona or a piece of software.

It names software. According to the Apify plugin listing, Apify Actors are "serverless cloud programs for web scraping, automation, and data processing". That definition has two parts. The first says what kind of thing an Actor is: a serverless program that runs in the cloud. The second says what Actors are for: scraping the web, automating tasks and processing data.

Once she knows this, the rest of the plugin reads clearly. It lets users run ready-made Actors from Apify or build and publish their own, and skills such as `apify-actor-development` and `apify-actorization` are about creating these cloud programs or converting existing projects into them.